Last spring, a language tutor exchanged messages with many prospective students who seemed keen and then stopped writing. Writing to each of them again feels awkward, and he keeps putting it off.

The `revive-quiet-leads` skill is designed for this. It is one of the skills in Lead Follow-Up for GoHighLevel, a plugin from MakeBox in the Claude marketplace. The skill finds GoHighLevel leads who stopped answering and writes one short message to bring each of them back. It is meant for requests about cold, dead, old or ghosted leads.

A condition applies to sending: the messages go out only after approval. The tutor can ask Claude about his old leads, read the short message written for each former prospect, and approve those he wants sent. A message he doesn't approve stays unsent.